# Self-check: Admin API requests for EFS customer-owned storage

Test yourself on the Claude Platform Admin API calls for Enterprise Frontier Safeguards (EFS), a beta in which customer-owned storage keeps Sealed Safety Data in your Amazon S3 bucket. *Activating* asks Anthropic to check the bucket. *Attaching* assigns it to a workspace.

**1. An activate request returns 400 and `error.details.error_code` is absent. What explains that?**
This is the response when Anthropic refuses the bucket's AWS account ID, bucket name, or region. Read `message` for the next step.

**2. An attach request fails with a documented code such as `storage_not_attachable`. Was anything saved?**
Nothing changed, unless `message` lists changes that were saved. For attach failures, `error.details.error_code` is the field to check.

**3. A request sets only `inference_data_privacy.safeguards_storage`. What is missing?**
It should also set `inference_data_privacy.human_review` to type `disabled`. EFS needs Anthropic Human Review off, and an attach through the Admin API doesn't switch it off by itself. Your team then takes over reviewing the workspace's Safety Cases.

**4. The target workspace is on Legacy Zero Data Retention (ZDR). What does attaching do?**
It moves the workspace to EFS. If the request fails with a `message` that the workspace can't move to your own storage, create a workspace with the bucket already attached. In the Claude Console on Claude Platform on AWS, a Legacy ZDR organization uses a new workspace, choosing the **Enterprise Frontier Safeguards** card and the bucket at creation.

**5. To switch buckets, should you detach the old one first?**
No, because new Sealed Safety Data can then go to Anthropic-managed storage. Register and activate the new bucket, then attach with its ID. If `transcripts_storage` names the old bucket, give it the new ID in that same request.